**Enterprise, personal, and project skills: precedence in Claude Code**

Claude Code has three skill locations with a fixed ranking. Enterprise skills sit in the managed settings directory that your organization deploys, personal skills in `~/.claude/skills/`, and project skills in a repository's `.claude/skills/`. When two of these hold a skill with the same directory name, enterprise wins over personal, and personal wins over project. With `deploy` in both `~/.claude/skills/` and the project's `.claude/skills/`, the command `/deploy` runs the personal skill.